**Q: I'm always a bit nervous about leaving a key pasted in a cell somewhere. Does the notebook audit in Anthropic's claude-cookbooks repo look for that automatically, or do I have to spot it myself?**

It looks automatically. The cookbook-audit skill in anthropics/claude-cookbooks runs its automated checks with this command, where `<path>` is the notebook:

```bash
python3 validate_notebook.py <path>
```

The script catches technical issues, and it also runs detect-secrets to scan the notebook for hardcoded API keys and credentials. Two files in the repository shape that scan. Custom detection patterns are defined in `scripts/detect-secrets/plugins.py`, and the results are checked against the baseline at `scripts/detect-secrets/.secrets.baseline`. The skill's checklist item "No hardcoded API keys" is noted as automatically checked by detect-secrets.